**Q: New to Claude Code here. Is there a switch that turns fast mode off, ideally one I don't have to redo each time?**

The environment variable `CLAUDE_CODE_DISABLE_FAST_MODE` disables fast mode in Claude Code when set to `1`. For a single terminal session on macOS, Linux or WSL, export it before launching:

```bash
export CLAUDE_CODE_DISABLE_FAST_MODE=1
claude
```

To have it apply every time `claude` runs, add it under the `env` key in a settings file such as `~/.claude/settings.json`, creating the file if it doesn't exist:

```json
{
  "env": {
    "CLAUDE_CODE_DISABLE_FAST_MODE": "1"
  }
}
```